The Meeting SDK Electron 5-Minute Preflight Runbook is a checklist file in the partner-built Zoom plugin, which lives in Anthropic's knowledge-work-plugins repository on GitHub. Its path inside the plugin is `skills/meeting-sdk/electron/RUNBOOK.md`. The file opens with the instruction "Use this before deep debugging," so it is meant as a first pass over a Zoom Meeting SDK integration built on Electron. The runbook describes itself as a recommended operational convention. It is not a required skill file, and the skill's entrypoint remains `SKILL.md`.